**Q: I'm on Windows, but all my compilers and scripts are set up in Linux under WSL. I figured the Code tab in Claude Desktop could only use my Windows tools unless I went through SSH. True?**

Not true. On Windows, the Code tab of Claude Desktop has a dedicated **WSL** environment, separate from the SSH option. It runs Claude inside a WSL 2 distribution on your machine, where Claude uses that distribution's Linux toolchain and native paths.

Select WSL as the environment when you start the session, because the environment determines where Claude executes. Two conditions apply: the option is for Windows only, and it's a WSL 2 distribution that Claude runs in.